**Absolute paths for local MCP servers**

An invalid path or a relative path is a possible cause to rule out when a local Model Context Protocol (MCP) server fails to appear in Claude Desktop. Write every path in full and confirm that it is valid. For the Filesystem Server, a desktop directory looks like `/Users/username/Desktop` on macOS and like `C:\\Users\\username\\Desktop` in the JSON on Windows, with your own username filled in. The place to review these paths is Claude Desktop's configuration file, `claude_desktop_config.json`.